**Python, TypeScript, Ruby, C#, CLI: what do I pass to drop the budget from a Claude Managed Agents session?**

Send an explicit null for `budget` in the session update. Claude Managed Agents (beta) treats that null as the request to remove the spending cap, and each tool spells it differently:

| Tool | Form |
| --- | --- |
| Python | `budget=None` |
| TypeScript | `budget: null` |
| Ruby | `budget: nil` |
| C# | `Budget = null` |
| CLI | `--budget null` |

Be certain before sending it, since removal is one-way. A non-null `budget` is accepted only on a session that currently has one, so the session can't be capped again. Work that paused at the old cap resumes automatically once the budget is gone.